Claude Security webhooks, apart from Slack webhooks, get a new signing secret and a new signature format with the move from the earlier version to the latest version. Anthropic's Claude changelog entry of November 23, 2026 warns that any receiver, meaning the system the webhook sends to, that checks signatures has to be updated. If it is not updated, its messages are dropped.